**Q: Can I see how many of a subagent's output tokens went to thinking? My Python Agent SDK result has `usage`, but I can't find a breakdown.**

Yes, for the last request. In the `Agent` tool's `"completed"` output, `usage` can contain `output_tokens_details`, and `thinking_tokens` inside it, when present, counts how many output tokens of the subagent's final API request were thinking tokens. It isn't a count for the whole run. If the key never appears, check your version: `output_tokens_details` requires Python Agent SDK v0.2.136 or later, which bundles Claude Code v2.1.228. Another `usage` key, `fallback_credit`, requires Python Agent SDK v0.2.162 or later, which bundles Claude Code v2.1.285.

```python
details = result["usage"].get("output_tokens_details") or {}
thinking = details.get("thinking_tokens")
```